In a workspace with Enterprise Frontier Safeguards (EFS) turned on, EFS applies to each request the workspace handles, whichever model the request calls. EFS is a beta feature, and on Claude Platform on AWS the workspace is the unit it is enabled for. Because coverage inside a workspace is total, an organization that wants EFS on part of its traffic needs separate workspaces: the covered traffic goes to a workspace with EFS on, and the remaining traffic goes to one without it.